**Making room for another MCP tunnel in Claude Enterprise**

To free a slot for a new MCP tunnel, remove an unused one together with whoever runs its tunnel stack. Choose carefully, because a removed tunnel is archived for good: setup returns 400 for it, and a new tunnel has to take its place. The alternative is to ask the Anthropic account team about the cap. These fixes answer **Limit of 10 tunnels reached** and also **This organization already has the maximum number of tunnels it may create**.